**Can I give extra permissions to just one plugin subagent in Claude Code through my settings file?**

You can grant the permissions in settings, but not to that subagent alone. Rules that you add to `permissions.allow` in `settings.json` or `settings.local.json` apply to the entire session. Whatever you allow there for the plugin's subagent is allowed for the rest of the session as well.

The question comes up because subagents loaded from a plugin ignore the `permissionMode` frontmatter field for security reasons, along with `hooks` and `mcpServers`. If a session-wide rule is broader than you want, the other route is to copy the agent file into `.claude/agents/` or `~/.claude/agents/`, where it is no longer loaded as a plugin subagent.